**Q: When Claude runs shell commands in Cowork, can we limit which hosts those commands can reach?**

Yes, through your organization's settings. Cowork (local mode) in Claude Desktop runs shell commands in a virtual machine (VM) on the member's computer, and an Owner decides which hosts that VM can reach.

Ask an Owner to open **Organization settings > Capabilities** and turn off the **Allow network egress** toggle under **Code execution**. With it off, the VM reaches only `anthropic.com` and `claude.com` hosts. If your organization has set up Cowork monitoring, which sends events to your OpenTelemetry collector, the VM can reach that collector too. The same toggle also applies to code execution in chat, and it doesn't limit web search or connectors.